WebFetch in Claude Code usually gives Claude an answer to a question about a page instead of the page's whole text, so Claude can wrongly report that a page doesn't cover a topic. The remedy is to ask Claude to fetch the page again and tell it what to look for. When the raw page is needed, ask Claude to run `curl` on the URL through the Bash tool, which executes shell commands in your environment.